Logging who joined or left a Zoom meeting requires the participant's name, and the webhook example in the partner-built Zoom plugin for Claude reads it from `payload.object.participant.user_name`:

```javascript
case 'meeting.participant_left':
  console.log(`👋 ${payload.object.participant.user_name} left`);
  // Update attendance
  break;
```

For messages about a meeting starting or ending, the same server prints the topic from `payload.object.topic`. Both paths begin at `payload`, one of the two fields that the handler takes from the webhook request body with `const { event, payload } = req.body;`, the other being `event`.